While writing a parser for a greenhouse-control agent's activity, a developer keeps guessing at field names and wants to see an actual payload. The Inspector side panel of the Claude Console session viewer (Developers and Admins only) has an Events tab for this purpose. For a Claude Managed Agents (beta) session, it lists every raw event on the current thread in the order the server sent them, and selecting an event displays its JSON.

One condition applies to streamed messages. The Deltas view, which shows a message's event deltas, is there only for a message that streamed while the page was open. A developer who needs those deltas should open the session first and keep the page up as the message arrives. In a multiagent session, another thread is viewed by selecting its lane in the timeline minimap.